`804820989669` identifies the Anthropic AWS account in the storage setup files that the Claude Console provides for Enterprise Frontier Safeguards (beta) on Claude Platform on AWS. Use it when reading CloudTrail: each `AssumeRole` call into the IAM roles your setup created should originate from the account that your setup file named. Should any other caller turn up, contact your Anthropic account team.